The "danger zone" is a group within project settings in the Canopy build plan, the specification for a JIRA-like project management app stored at `prompts/canopy/BUILD_PLAN.md` in Anthropic's archived repository anthropics/riv2025-long-horizon-coding-agent-demo. It contains three actions. Archiving a project is reversible. Deleting a project is irreversible and requires confirmation. Exporting project data produces JSON.